**Q: Does a remote MCP server always hold up the first turn in the Claude Agent SDK while it connects?**

Not always. If an HTTP or SSE Model Context Protocol (MCP) server has a cached tool list, the first turn doesn't wait for it at all. The turn starts with the cached tools.

The exception covers only HTTP and SSE servers, and only those with a cached tool list. It takes priority over the other first-turn rules, so it holds even when the server provides your `permissionPromptToolName` tool. Without the cache, a server falls under the remaining rules. For example, an ordinary HTTP or SSE server in `options.mcpServers` makes the first turn wait until it connects or fails, with the connection timing out after `MCP_TIMEOUT`.